**I interrupted my agent and got `end_turn`. Shouldn't there be an "interrupted" stop reason?**

*Claude Managed Agents. I assumed `end_turn` meant the task completed normally, so now I'm unsure how to carry on.*

An interrupt is reported as `end_turn` too. In Claude Managed Agents (beta), a `session.status_idle` event whose `stop_reason.type` is `end_turn` covers two situations: the agent finished its turn by itself, or you interrupted it. That value therefore isn't proof that the agent got to the end of its work.

The way forward is identical in both situations. Once you have something for the agent to do, send the session a `user.message` event, the same event type that started its work. In Python:

```python
client.beta.sessions.events.send(
    session.id,
    events=[
        {
            "type": "user.message",
            "content": [{"type": "text", "text": "Look only at utils.py for now"}],
        },
    ],
)
```